**Does reasoning get lost when a chat goes Claude Fable 5.2, then `claude-opus-5` after a refusal, then back to Claude Fable 5.2?**

Generally not on the return leg. When a conversation comes back to the model you first requested, Claude reads two sets of thinking: what the requested model wrote and what the fallback model wrote. The outbound leg is different, because no permitted fallback model can read the thinking of the model that declined.

Check one exception before relying on this. Certain model pairs work only on the cloud platforms listed in Claude's Preserved thinking documentation, so confirm your pair and your platform there. The default advice for later turns is still to stay on the model that answered.